**Is the code behind the skills in Claude for Teachers published anywhere, or is it all closed off?**

It is published on GitHub. The repository anthropics/k12-teacher-skills, titled "Agent Skills for K-12 Teachers", holds the source code for the agent skills that come with Claude for Teachers. It also holds the evaluation framework for those skills, so both the skills themselves and the means of evaluating them are in one place. The skill content sits in the `plugin/` directory and the evaluation material sits in `evals/`. To get a local copy, run:

```
git clone https://github.com/anthropics/k12-teacher-skills
```